To paste in an API specification and explore its authentication flows, a developer can use a free web interface reachable from any browser, desktop or mobile device, which is Claude.ai. To have a whole codebase analyzed and get generated clients with error handling, along with authentication flows that follow the project's existing patterns, the option is an agentic terminal tool, Claude Code. Anthropic described both routes this way on October 27, 2025 in "How to integrate APIs seamlessly."